`max_tokens` takes two different values in Anthropic's cURL examples for the Claude Messages API. Ordinary, non-streaming requests set it to 16000, while the streaming request, the one with `"stream": true`, sets it to 64000. The model is `claude-opus-5-6` in both cases. Here is the ordinary body followed by the streaming one:

```json
{"model":"claude-opus-5-6","max_tokens":16000,"messages":[{"role":"user","content":"Hello"}]}
```

```json
{"model":"claude-opus-5-6","max_tokens":64000,"stream":true,"messages":[{"role":"user","content":"Write a haiku"}]}
```